Tomás has just taken over IT for a design agency that has a Claude Console organization. His predecessor left no notes on which network addresses the organization permits, and Tomás wants to fetch that list with a request before he changes anything.

The starting step of Anthropic's IP Allowlist API is exactly this read. An IP allowlist is an organization's list of permitted IP addresses, and Anthropic tells organizations to begin by reading the current one through the Admin API with this request:

```
GET /v1/organizations/ip_allowlist
```

The request goes with a beta header:

```
admin-ip-allowlist-2026-10-22
```

The IP Allowlist API docs show how to make the call. As announced on Dec 9, 2026, the API is in beta for eligible Claude Enterprise and Claude Console organizations and may change during the beta. If the agency is eligible, Tomás can also replace the list through the Admin API.